**Step 6 of `/legal-response`: Template Creation**

Step 6 of the `/legal-response` skill in Anthropic's Legal Productivity Plugin is titled Template Creation (If No Template Exists). It applies when the user wants to create a new template. Claude is told to walk through the skill's Template Creation Guide, present the finished template for review, and suggest that the user save the approved template to their local settings for future use.